Where the pod or container name sits inside a SPIFFE ID determines how you write a Claude API federation rule for Idira Secure Workload Access. A name in the final position is swapped for `*`, keeping the `/` before it, giving a value like `spiffe://prod.example.com/k8s-nodegroup/ns/my-namespace/sa/my-service-account/*`. A name further left also becomes `*`, but because every workload beginning with that prefix would be let in, the remaining part of the ID needs its own check. In Workload Identity Federation, the wildcard goes in `subject_prefix` and that extra check goes in a `condition`.